Marta leads a small backend team and uses a project in the Code part of Claude Desktop. The database schema is about to be redesigned, and she wants the project to stop coordinating work and starting fresh sessions until the new design is agreed.

Pause Project is the feature for this. Claude Desktop v1.24012.0 (2026-07-21) added it to Code, and it is used from settings. It pauses two things: the project's coordinator and the spawning of new sessions. While the project is paused, a Resume banner shows above the composer, the box where messages are typed. Marta pauses the project from settings on Monday, sees the banner each time she opens it during the week, and resumes once the schema is settled.